An operations lead, Kwame, is wary of tools that write files into his team's folders without asking. Before trying a search for his company's brand documents, he wants to know what will be created and when.

The `/brand-voice:discover-brand` command, part of Tribe AI's Brand Voice plugin for Claude Cowork, tells Claude to answer that up front. Before doing anything else, Claude is to orient the user briefly: the process will search their connected platforms, produce a discovery report, and then optionally generate brand guidelines and save them to `.claude/brand-voice-guidelines.md` in the working folder. Nothing is saved until the user explicitly approves. The orientation is meant to run 2-3 sentences rather than recite the full workflow, so Kwame gets a short preview and keeps the decision about saving.